A rejected Claude API request that mixes web tools with sandboxed code execution may have a version mismatch in its `tools` array. Check two dates. First, see whether the web search or web fetch type is dated `_20260209` or later; `web_fetch_20260318` is one such type. Second, see whether the code execution type is older than `_20260120`. When both are true, the API refuses the combination, and the fix is to declare `code_execution_20260120` or later.

```json
[
  { "type": "web_fetch_20260318", "name": "web_fetch" },
  { "type": "code_execution_20260120", "name": "code_execution" }
]
```